**Memo to the content indexing team: style rules for records that Claude will cite**

Our help center articles are sent to the Claude Messages API as `search_result` blocks. Each block has a `source`, a `title` and a `content` array, and every citation from `claude-opus-5-6` carries the source and title that we provided. What the index stores is therefore what readers see as attribution.

**Sources.** Store a clear URL that will stay valid. Settle on one source format and apply it across the application, so that articles and release pages do not end up with different conventions.

**Titles.** Write something descriptive that accurately reflects what the record contains. "API Documentation" tells a reader what was cited, while "page 14" does not.

**Body text.** Break long articles at logical points into separate text blocks. A citation's `cited_text` contains exactly the text of the blocks it covers, so smaller, focused blocks give finer citation boundaries, and a single large block means each citation returns the full text. Keep formatting the same from record to record.

**Media.** Leave diagrams and other media out of the record, since only text is supported inside a search result. When a diagram matters to a question, the application can send it as its own image block alongside the search results in the user message.

A record that follows these rules:

```json
{
  "type": "search_result",
  "source": "https://docs.company.com/api-guide",
  "title": "API Documentation",
  "content": [
    { "type": "text", "text": "Authentication: All API requests require an API key." },
    { "type": "text", "text": "Error Handling: The API returns standard HTTP status codes." }
  ],
  "citations": { "enabled": true }
}
```